`allowed_tools` is a field of a Claude Code plugin eval case. In `claude plugin eval` runs (v2.1.269 or later), read-only tools listed there are pre-approved with no `--allow-tools` grant. The eligible tools are `Read`, `Glob`, `Grep`, `Skill`, `Agent`, `TodoWrite`, and the task tools `TaskCreate`, `TaskGet`, `TaskList`, `TaskUpdate`, and `TaskStop`. Mocked MCP tools, which answer from mock files, are pre-approved too. Listing `Read`, `Glob`, or `Grep` doesn't pre-approve every path on your machine.